# Annotated terminal session: a fresh Linux server becomes an `ant` worker

An engineer is turning a new Linux server into an environment worker, the process that executes tool calls for a self-hosted sandbox in Claude Managed Agents (beta) on the Claude API. She already has an agent and its ID, and her laptop has the Python SDK for creating sessions and reading queue stats.

She starts by checking the shell, because the host needs Bash at exactly `/bin/bash`. No inbound firewall rule is required, as the worker needs only outbound HTTPS.

```bash
ls /bin/bash
```

Next comes the CLI. The install script works on macOS, Linux and WSL.

```bash
curl -fsSL https://platform.claude.com/install/ant.sh | sh
ant --version
```

Building from source was the alternative, given Go 1.26.11 or later:

```bash
go install github.com/anthropics/anthropic-cli/v2/cmd/ant@latest
export PATH="$PATH:$(go env GOPATH)/bin"   # if not already on PATH
```

She then exports two variables. The first is the environment key, which authenticates the worker to its queue, and the second identifies the environment.

```bash
export ANTHROPIC_ENVIRONMENT_KEY="sk-ant-oat01-..."
export ANTHROPIC_ENVIRONMENT_ID="env_..."
```

`ANTHROPIC_API_KEY` is absent on purpose. Her Claude API key stays on the laptop, because the agent's tool calls run on this server and could read anything of that kind left here.

Finally she creates the working directory and starts polling.

```bash
sudo mkdir -p /workspace && sudo chown "$USER" /workspace
ant beta:worker poll --workdir /workspace
```

She picks `/workspace` because Anthropic's cloud sandboxes keep skills and repositories at that path. Had she dropped `--workdir`, the worker would have used whatever directory she was standing in. The command does not exit by itself: it reads the two exported variables and polls until she stops it.